**Reading a budgeted session create call, one argument at a time (Python SDK)**

Claude Managed Agents, a beta that uses the `managed-agents-2026-04-01` header, lets you limit how much a session may spend. This call sets the limit at $5:

```python
session = client.beta.sessions.create(
    agent=agent.id,
    environment_id=environment.id,
    budget={
        "type": "limit",
        "max_list_cost": {"amount": "500", "currency": "USD"},
    },
)
```

`agent` and `environment_id` identify the agent and its environment. Everything about spending sits inside `budget`, which is optional.

`"type": "limit"` has no alternatives, because `"limit"` is the one value the field takes.

`max_list_cost` holds the cap. Java and PHP developers see this field as `maxListCost`, and C# and Go developers see it as `MaxListCost`.

`"amount": "500"` counts US cents, which is why five dollars has no decimal point. Three rules govern the value: it is a string of whole cents, it has no leading zeros, and it is greater than zero. A developer who wants a $25 cap writes `"2500"`, since `"25.00"` is rejected. The platform takes a string so that float rounding is never applied to the cap.

`"currency": "USD"` is an uppercase ISO-4217 code, and no currency other than `USD` is supported.

The position of `budget` in the create call matters too. Creation is the only moment when a session can gain a budget, and a later attempt to add one to a session that started without it returns a 400 error. A session that does start with a cap is flexible afterward: the cap can be changed or removed at any time.